Anthropic's "Skills explained" guide tabulates what each Claude building block contains and whether it can include code. Skills contain instructions, code and assets. Prompts contain natural language, and Projects contain documents and context. Subagents contain full agent logic, while MCP (the Model Context Protocol) contains tool definitions. On the question of code, the table answers yes for Skills, subagents and MCP, and no for prompts and Projects.